**Memo to the operations team of a nonprofit: setting up Claude**

This memo covers four topics from our planning meeting.

**Tools we already use.** Claude for Nonprofits, Anthropic's industry solution for organizations like ours, offers connectors for Benevity, Blackbaud and Candid. A connector is an integration that links Claude to an outside tool. We use Blackbaud and Candid, so both are covered.

**Our volunteer scheduling system.** We wrote this system ourselves, which makes it the proprietary kind of tool that an organization integrates on its own. There are two ways to build the integration. The first is a custom connector, for which our developer would develop and deploy a Remote MCP server (Remote MCP is what Claude's web-based connectors use). The second is a desktop extension that staff install, built with MCPB, the tooling for installable desktop extensions. Our developer will recommend one at the next meeting.

**Staff who work away from a desk.** Our outreach coordinators carry a mix of iPhones and Android phones. The Claude Mobile Apps are available for iOS and Android, so everyone is covered. Coordinators who would rather speak than type can use voice mode or dictation, and the apps also offer widgets and shortcuts.

**Contract terms.** Whoever reads the agreement should know that Anthropic's Data Processing Addendum (DPA) is incorporated into the Commercial Terms of Service automatically.